Which models will still let a subtitle-translation studio hold randomness low? The studio runs some jobs on the Claude API and others on Amazon Bedrock, and its documented workflow relies on repeatable wording.

On API version `2023-06-01`, the one sent by the `anthropic` Python SDK 1.x, the sampling parameters `temperature`, `top_p` and `top_k` are accepted by the Claude 4.6 / 4.5 line: Opus 4.6, Sonnet 4.6, Haiku 4.5, and Opus 4.5 until its retirement on 2027-01-22. Older models that Amazon Bedrock and Google Cloud Vertex AI still serve accept them too, and those platforms set their own retirement schedules, which the studio must check for its Bedrock jobs.

Newer models are out: Opus 4.7 and later return a 400, and Sonnet 5, 5.5, 5.6 and Haiku 5.5 reject non-default values. API version `2026-10-21` rejects all three on every model.